**Q: Our team runs an older Claude Code build through Amazon Bedrock, and `ultrathink` doesn't seem to bump the effort up. What's the workaround?**

Set the effort level to `xhigh` directly. The `ultrathink` keyword can't raise a turn to `xhigh` everywhere. For example, it can't do so before Claude Code v2.1.347 on Amazon Bedrock, Google Cloud's Agent Platform, or a Claude apps gateway.

You can launch a single session at that level:

```bash
claude --effort xhigh
```

Inside a session, `/effort xhigh` also sets it, and in an interactive session on your machine it saves the level as your default for that model. The model must support `xhigh`; Opus 4.6, for instance, runs that setting as `high`.